**Q: I run several Claude Code background sessions. How do I get alerted when one of them has a question for me?**

Register a `Notification` hook, a shell command that Claude Code runs on notifications, with the matcher `agent_needs_input`. It fires when a background session starts waiting on your input, provided agent view is open at the time.

The same matcher fires in two terminal-session situations as well, each once you haven't typed for about six seconds:

1. The session shows you a terminal setup question for an agent team teammate. This case needs Claude Code v2.1.248 or later.
2. The session shows auto mode's notice about classifier request charges.

So an alert from this hook doesn't always come from a background session; check your terminal session too.